**Q: I'm setting up folder-style filtering on the `anthropic_beta_memories` data source. Is there anything I shouldn't put in the prefix string?**

Keep secrets and personally identifiable information out of it. The filter you mean is `path_prefix`, an optional argument of `anthropic_beta_memories` in the Anthropic Terraform provider that restricts the listing to memories whose path starts with a given string, such as `/notes/`. Its value appears in request URLs, and that exposure is the reason for the warning. There is also a format rule: the prefix must end with `/`.